**Refresh requests for apps that use signing in with Claude**

A refresh request is a token request that carries `grant_type` with the value `refresh_token`, together with the `refresh_token` that the app currently holds. In signing in with Claude, a Beta Service whose behavior can change during the beta, an app sends this request whenever it needs a current ID token. One example is confirming that the person's access hasn't ended. The app only holds a refresh token if the person's sign-in included the `offline_access` scope.